`expires_at` is a field of the `UserProfileActionURL` object, which the Claude API returns from the Create Action URL endpoint. It says when the URL in the same object stops working. The value is a date-time string in RFC 3339 format:

```json
"expires_at": "2026-03-15T10:15:00Z"
```

Until that time, anyone who holds the URL can open it.